Because the built-in tools of Claude Managed Agents are in beta on every model, using them calls for a beta header, the mechanism that gives access to features ahead of the standard API. The agent toolset, which lets Claude run bash commands and work with sandbox files during a session, lists a single required value:

```
managed-agents-2026-04-01
```